# Dashboard specification: advisor health panels

**Scope.** These panels monitor Claude Messages API traffic that includes the advisor tool, a beta tool (type `advisor_20260301`) through which an executor model asks a higher-intelligence advisor model for a plan mid-generation.

**Data source.** HTTP error counts cannot feed these panels, because a request succeeds even when its advisor call fails. The executor receives the error and finishes without further advice. The collector therefore scans the assistant content of successful responses for blocks of this shape:

```json
{
  "type": "advisor_tool_result",
  "tool_use_id": "srvtoolu_abc123",
  "content": {
    "type": "advisor_tool_result_error",
    "error_code": "overloaded"
  }
}
```

Each match is counted under its `error_code`.

| Panel | Codes | What a data point means |
| --- | --- | --- |
| Sub-inference trouble | `too_many_requests` | The advisor call was rate-limited. |
| | `overloaded` | The advisor call ran into capacity limits. |
| | `execution_time_exceeded` | The advisor call timed out. |
| Limits reached | `prompt_too_long` | The transcript was larger than the advisor model's context window. |
| | `max_uses_exceeded` | The turn had used up the `max_uses` allowance in the tool definition. |
| Model availability | `model_not_found` | The advisor model named in the tool definition is not available. |
| Remainder | `unavailable` | The advisor failed in a way that no other code describes. |

**Counting note.** A single turn can emit `max_uses_exceeded` several times, since every advisor call after the cap in that turn gets the same error. Show both the raw count and the number of distinct turns, so that one persistent executor is not mistaken for many affected tasks.

**Labelling note.** Title the last panel "Other advisor failures". The code `unavailable` is the catch-all, while a configured model that is not available has its own code, `model_not_found`.